**Q: Can I pull a stored secret back out of a vault on Claude Platform on AWS? I have `GetVault` and want to copy a credential's value into another system.**

You can't retrieve it that way. The `aws-external-anthropic:GetVault` IAM action does let you read credentials, through these two routes:

```text
GET /v1/vaults/{id}/credentials
GET /v1/vaults/{id}/credentials/{id}
```

The secret fields of a vault credential, however, are write-only. You supply them when writing the credential, and `GetVault` never returns them. A principal with `GetVault` can therefore list a vault's credentials and open an individual one, while the secret values stay unexposed. To use the value elsewhere, take it from wherever it originally came from.